**Q: I'm nervous about hitting archive on an old Cowork project. Will it wipe the files on my computer?**

It won't. Archiving a classic project in Claude Cowork leaves any related files and folders stored on your computer untouched.

What changes is what you see in the app. The project's metadata is removed from the UI (the user interface), but that metadata isn't removed locally. If your project drew on a folder of spreadsheets and drafts, for example, that folder and its contents are in the same state after archiving as they were before. Archiving also isn't a way to clear those files off your machine, since it doesn't affect them.